A ski resort's guest concierge runs on Claude, and its developer plans to prove that a new Amazon S3 bucket is ready by uploading a file by hand. The check to run is Anthropic's own.

Customer-owned storage, part of Enterprise Frontier Safeguards (EFS, in beta), keeps a workspace's Sealed Safety Data in a bucket in your cloud account. Before a workspace uses that bucket, Anthropic checks the bucket, its key, and the roles for Sealed Safety Data. There are two ways to start the check. In the Claude Console, click **Test setup** in the **Connect storage** dialog. In the Admin API, activate the External Storage, which is Anthropic's record of the bucket. In Python:

```python
client = anthropic.Anthropic()

storage = client.beta.organization.external_storage.activate(
    "estrg_01SDCCSbTxrXDpWc1phhtcfK"
)
```

Once the check passes, the developer can select or attach the bucket for the concierge's workspace.